`event_start` and `event_deltas` are the two names to know when replies in the Chat SDK × Claude Managed Agents quickstart arrive but never stream. If no `event_start` ever arrives, the org does not have session streaming enabled. If the SDK installed in `node_modules` is older than 0.109.0, it does not know `event_deltas`. Either cause gives the same symptom, and in both cases everything else in the quickstart still works.